Adding a repository in the scheduled task form is one way a user ends up with a task whose runs are mostly missing from the Compliance API's list of cloud sessions, the remote session list for Claude Enterprise organizations. A GitHub event trigger or an API trigger in that form has the same effect. Each of these example choices creates a Claude Code cloud scheduled task.